**For the beta flag on Claude Tag domain rules, I assumed I'd just write something like `claude-tag`. Is that the value?**

No, the value is longer and includes a date. The Claude API's example for Create Bundle Domain, which adds a network allow or block rule to a Claude Tag Bundle, uses `experimental-claude-tag-2026-10-21` in the `anthropic-beta` header. It pairs that with `anthropic-version: 2026-10-21`, so the same date appears in both:

```bash
-H 'anthropic-version: 2026-10-21' \
-H 'anthropic-beta: experimental-claude-tag-2026-10-21'
```

Both headers are marked optional for `POST /v1/organizations/claude_tag/bundles/{bundle_id}/domains`, but the example sends them together, along with `Content-Type: application/json` and a bearer `Authorization` header.